**My investment committee will question every number. How do I check where the figures in a memo drafted by Claude came from?**

Ask Claude for citations in a follow-up message. Claude can trace every number and claim in the memo back to its source and show you exactly where each piece of information originated. Spell out the details you want, for example:

> Cite the exact source for each metric. I need the platform name, the date pulled, and which filing or transcript.

You can also point at particular items, such as the Q3 revenue number, the analyst report behind a margin expansion claim, or specific competitor data points. The underlying memo workflow, which draws on financial data connectors, uses capabilities available to Claude Enterprise customers and may require provider subscriptions or licenses.